The night before a board meeting, a finance analyst at a subscription business has a result that looks very good: long-term customers report high satisfaction. She worries that customers who cancelled are missing from the data, or that she rolled up the monthly numbers the wrong way.

The Data plugin for Claude includes a command for this moment. `/validate` runs QA (quality assurance) on an analysis before it is shared. The plugin's pre-delivery validation is meant to catch issues like survivorship bias or incorrect aggregation before results go to stakeholders. Survivorship bias means drawing conclusions only from the cases that remained, which is her first worry. Incorrect aggregation means combining values wrongly, which is her second. She would run `/validate` on the analysis before sending it to the board.